**Is there a way to see at what size my Claude Code session will compact?**

Yes. Run the command with no value:

```text
/autocompact
```

It shows your session's auto-compact window, which is how full the context can get before Claude Code compacts the conversation. In a resumed conversation, wait for a reply from Claude before you run it.

Check again after you switch to a newer model. The default setting, `auto`, is tuned per model. It is 400K on current native 1M models (the Fable models, Sonnet 5 and later, Haiku 5.5, and Opus 4.7 and later), but Anthropic continues to evaluate `auto` for future models and can set a different window for them.